**Post-incident review: the progress panel that slowed to a trickle**

*Background.* A travel-planning product runs Claude Opus 5.6 on the Claude API with tools for searching flights and hotels. A side panel shows progress updates, the short notes that Claude writes between tool calls. The requests set `display: "updates"` and send the `thinking-display-updates-2026-08-18` beta. Under that setting, every `thinking` block that has text is an update, so the panel can tell travelers what the agent is doing while Claude's reasoning stays hidden.

*What happened.* After a release, users reported that the panel sat unchanged for long stretches. Requests still succeeded, and some updates still arrived with text.

*Investigation.* The team first suspected the display setting. That was ruled out: without the beta, `"updates"` returns a 400 `invalid_request_error`, and the default value, `"omitted"`, would have left every update block empty. The team then asked the two questions that apply whenever an app shows fewer updates than expected. Had the effort level gone up? Had the tool-call chains grown long? Both answers were yes. The release had raised effort, and a new multi-city mode strung many searches together. Claude Opus 5.6 writes fewer updates under either condition.

*Fix.* The system prompt now asks for updates, which is a documented remedy for this drop:

```text
While you plan a trip, tell the traveler what you just found and what you are searching for next before you call a tool.
```

*Limits of the fix.* Each tool call has at most 1 update before it, and Claude can skip any of them, so the panel keeps its last note on screen until a new one arrives. On Claude Opus 5.6, only notes longer than a sentence or two become updates. Shorter remarks stay `text` blocks, and a panel that reads only `thinking` blocks does not show them.